**`/rc:apikey`**

`/rc:apikey` is a slash command in the RevenueCat plugin for Claude Code, the plugin that manages a RevenueCat in-app purchase backend. It retrieves the project's public SDK keys. Along with the keys, the command supplies ready-to-use code in Swift, Kotlin, or JavaScript.

```
/rc:apikey
```